**I'm new to this and want everything in hand before I open the wizard. What do I need to collect from our app registration to set up a Claude for Government connector with a pre-registered OAuth app?**

Have the app's client ID ready. For a single-tenant Microsoft Entra app, you also need its tenant ID and its scope. These details go with the **OAuth (pre-registered app)** authentication option, which you choose when the MCP server's sign-in provider has you create an app and copy its client ID.

A client secret isn't on the list, because neither OAuth option in Claude for Government stores a secret. If the provider requires a client secret, members can't connect to that server. Note too that a connector with a tenant ID is not delivered to the Claude Code command-line tool.